**We bill customers through their user profiles on live Messages API calls. I assume the same `billing_policy` works if I move those jobs into a batch?**

It doesn't. Message Batches does not currently support billing the customer behind a user profile, which is what `"bill_to": "user_profile"` does on the beta Messages API. For requests in a batch, omit `billing_policy` or send the default, which bills your organization:

```json
{"billing_policy": {"type": "billing_policy", "bill_to": "self"}}
```

If a request in a batch does set `"bill_to": "user_profile"`, it gets an `errored` result with an `invalid_request_error`. Nobody is billed for that request, neither you nor the customer. The failure is limited to that one request, and the batch's other requests run as usual.